**Q: What changes in Anthropic's design-critique skill once I hook up my other tools?**

It depends on which connector, meaning a link to an outside tool, is in place. The skill, part of the Design plugin in anthropics/knowledge-work-plugins, names two. If a design tool connector is connected, it tells Claude to pull the design directly from Figma, inspect components, tokens and layers, and compare the design against the existing design system for consistency. If a user feedback connector is connected, it tells Claude to cross-reference design decisions with recent user feedback and support tickets. Both sets of instructions are conditional and apply only when the matching connector is connected.